A podcast-summary service splits its Claude usage report by location, and the developer finds a chunk labeled `"not_available"`. She suspects a bug in her script. The label is expected on the legacy Usage and Cost API usage endpoint for Claude Console organizations. Models released before February 2026, meaning those prior to Claude Opus 4.6 and Claude Sonnet 4.6, do not support the `inference_geo` request parameter, so their usage carries `"not_available"` in the `inference_geo` data residency dimension. The value also works as a filter, which lets her list which older models are still in use:

```bash
curl "https://api.anthropic.com/v1/organizations/usage_report/messages?\
starting_at=2026-02-01T00:00:00Z&\
ending_at=2026-02-08T00:00:00Z&\
inference_geos[]=not_available&\
group_by[]=model&\
bucket_width=1d" \
  -H "anthropic-version: 2026-10-21" \
  -H "x-api-key: $ANTHROPIC_ADMIN_KEY"
```